**Seeing "Repeated 529 Overloaded errors" after only three failures**

A Claude Code user with an API key and an Opus model gets the message "Repeated 529 Overloaded errors" once the third `529` arrives. That is well short of the default 10 retries for failed API requests. Overloaded errors can cut retrying off before the limit in `CLAUDE_CODE_MAX_RETRIES` is reached, so that variable's number isn't guaranteed for them. Configuring a fallback model changes the outcome: in place of the error, Claude Code moves to the fallback model.